**When users blame the connector**

Complaints aimed at a connector can really be about missing workflow guidance. Related symptoms include users who connect and then have no idea of the next step, "how do I do X" support tickets, conversations that begin from scratch every time, and uneven results caused by differently worded prompts. Anthropic's guide to building skills for Claude attributes all five to one situation: an MCP integration, the link between Claude and a service, offered without skills.